An analyst has survey answers in JSON, a budget in .xlsx, an older .xls sheet, a JPEG photo, a PNG screenshot and notes in .txt. Each can be uploaded through the Files API and processed in Claude's sandbox. So can CSV and XML data, GIF and WebP images, and other text files such as .md and .py. The processing is done by the Python environment of the Claude API's code execution tool.